**Once a subagent's idle event names a pending call, that call must already be on my stream and safe to confirm. Correct?**

Not necessarily. On the primary stream of a Claude Managed Agents session (beta), which is the session-level event stream, a subagent's `session.thread_status_idle` event can come earlier than the events named in its `stop_reason.event_ids`. This applies to `agent.tool_use`, `agent.mcp_tool_use` and `agent.custom_tool_use` events.

If you take an ID from that list and post a `user.tool_confirmation` before the call's event has arrived, the request can fail with a 400 error. To stay clear of it, answer each call when its own event shows up on the primary stream with `evaluated_permission` set to `ask`.